**Token counting on Claude Platform: what it measures**

Token counting tells a developer how many tokens a message contains before that message goes to Claude. The number serves three purposes: managing rate limits and costs proactively, making model routing decisions, and shaping a prompt to a specific length.

The feature is exposed through the `messages/count_tokens` endpoint. It takes the same structured list of inputs used to create a message, so a request can carry a system prompt, tools, images and PDFs. Its response holds the total number of input tokens in a field named `input_tokens`.

In the Python SDK the call is `client.messages.count_tokens`:

```python
import anthropic

client = anthropic.Anthropic()

response = client.messages.count_tokens(
    model="claude-opus-5-6",
    system="You are a scientist",
    messages=[{"role": "user", "content": "Hello, Claude"}],
)

print(response.json())
```

For this request to `claude-opus-5-6`, the printed result is:

```json
{ "input_tokens": 14 }
```

Two qualifications apply to that figure. First, it is an estimate. When the same message is created through the Messages API, the actual number of input tokens might in some cases differ by a small amount. Second, the count might include tokens that Anthropic adds automatically for system optimizations. Those system-added tokens are not billed, because billing reflects only the developer's own content. A count is therefore a close planning number for limits, routing and prompt length, and it can contain tokens that never appear as a charge.